**Registering people for a Zoom webinar, singly or in batch**

Adding a registrant to a webinar takes a POST to `/webinars/{webinarId}/registrants` (`webinarRegistrantCreate`), and a GET there returns the registrant list (`webinarRegistrants`). For batch registration, the Zoom Meetings API uses a different address: `POST /webinars/{webinarId}/batch_registrants`, named `addBatchWebinarRegistrants`. To look up or remove one person, target `/webinars/{webinarId}/registrants/{registrantId}` with GET (`webinarRegistrantGet`) or DELETE (`deleteWebinarRegistrant`). The Meetings reference in the partner-built Zoom plugin, kept in Anthropic's knowledge-work-plugins repository, names each of these.